A regional sales director reviews a large deal and suspects that nobody with budget authority has been contacted. She also heard that the person who first backed the purchase changed jobs.

The buying-committee workflow in the account-research skill of the Common Room plugin, in Anthropic's knowledge-work-plugins repository, addresses both concerns. Claude is told to name the gaps against the roles the deal needs, taking those roles from the company context (what the user's company sells and to whom) or asking the user. A champion who has left the company gets flagged.

For each gap, Claude looks among Prospector contacts, people not in the workspace, at the account's domain, filtered by title and seniority. It shows two or three candidates per gap, each with their title and why they fit, so the director has a short list to choose from.